**Our cost-sensitive pipeline runs on `claude-haiku-5-5`. Now we need to read scanned receipts. Do we have to upgrade to Opus to get image input?**

No upgrade is required for access. Vision, which is Claude's ability to accept images as input and interpret them, comes with every Claude model. `claude-haiku-5-5` takes images, and so do `claude-sonnet-5-6`, `claude-opus-5-6` and older models such as `claude-opus-4-5-20251101`. There is no separate vision model to switch to, so keep your current model ID and add `image` content blocks to your Messages API requests. What does vary is the platform: Amazon Bedrock and Claude Models on Google Cloud (Google managed) accept only base64-encoded images, whichever model you call.